An engineer at a logistics software firm creates an app so that freight brokers can link their organizations and be billed for the Claude requests made for them. A friendly broker tries to link on day one and is refused, and the app receives `access_denied`. The engineer is surprised, since Anthropic invoices his firm for API usage and he expected fewer restrictions.

In Linked billing, a beta feature of Claude Platform OAuth, invoiced billing (being invoiced for usage, with no prepaid credits) doesn't remove the testing stage. The new app has the status **Testing**, and only people on its **Test users** list can link. Each of them must set a monthly spend cap of $50 USD or less, and they can't remove it. He can add the broker as a test user in the Claude Console, or publish the app.